"Auto-continue when limits reset" is one of two conditions for a workflow behavior that Claude Desktop v5.11492.5 (2026-11-13) introduced in local Code sessions. With that release, a workflow paused on reaching the usage limit of the person's Claude plan and continued after the limit reset. This happened if the option was on and the reset was within a day.